Priya manages a cell culture lab and keeps a text file of instructions for one recurring job. Every time the job comes up, she copies the instructions into a new chat with Claude and hopes she grabbed the latest version. She wants Claude to use those instructions on its own when the job appears.

What Priya wants is a Claude skill. A skill is a set of written instructions that Claude opens when a job matches it. Once her instructions are saved as a skill, Claude opens them when she brings it a job that fits.

Claude Academy's AI Fluency for Scientists (beta) course has learners build one by scoping the skill with Claude, asking Claude to write it, trimming the instructions, and then saving it under a name they will remember.